**Token counting, task budgets, session budgets and explicit cache breakpoints**

Token counting reports how many tokens a message contains before it is sent to Claude. Task budgets tell Claude how many tokens it has for a full agentic loop, so it can plan and finish before running out. Session budgets set a hard US-dollar spending limit on one session, measured at public list prices; a Managed Agents budget amount is in cents, so "500" means $5. Explicit cache breakpoints place `cache_control` on individual content blocks to choose exactly what prompt caching, the reuse of a prompt prefix from a recent request, stores. All four are Claude Platform features.